**Avoiding a hand-written tool-use loop**

Roughly half the lines of code for the same agent behavior is the saving that Anthropic's Agent SDK workshop estimates for developers who stop writing their own `while stop_reason == "tool_use"` loop. They subscribe to a stream of messages and get sessions, retries and streaming out of the box. The layer that supplies all of this is the Claude Agent SDK, taught in the workshop through its Python API. It isn't strictly required: the raw Messages API can build every agent in that workshop, at the price of writing the loop yourself.